Version 0.1.51 of `claude-agent-sdk`, the Python package of the Claude Agent SDK, is where session management functions landed. These functions list, read, rename, tag and fork conversations stored on disk, and using them requires that version or a newer one. An install command with a minimum version makes sure of this:

```bash
pip install -U "claude-agent-sdk>=0.1.51"
```